**Q: After upgrading the Anthropic Java SDK I kept passing `user-profiles-2026-09-04` to the beta user profiles calls, as I always have. Is that still right?**

Not if you want responses that match the SDK's types. In version 3.18.0 (2026-12-07) of the Anthropic Java SDK, the beta user profiles resource stopped sending a beta value by default. It took on the same fields as the generally available resource, plus `policy_attestations`, and it kept the enrollment URL method.

Passing `user-profiles-2026-08-18` or `user-profiles-2026-09-04` returns that older format, which the types in 3.18.0 do not describe. Drop those values to get the format that the types cover. To read or write `policy_attestations`, pass the beta value `platform-efs-attestation-2026-11-05`.